A screenwriting tool shows Claude's draft as it arrives. One writer reports that the text began appearing, went quiet for several minutes, and then the request failed. The tool also makes quick non-streaming calls for title ideas, and those limits should stay as they are.

In the Anthropic Python SDK, a stream that has already started fails by default once 5 minutes pass with no data. The way to change this is to give `timeout` to `with_options()` on the streaming request itself. `None` removes the limit:

```python
from anthropic import Anthropic

client = Anthropic()

stream = client.with_options(timeout=None).messages.create(
    max_tokens=1024,
    messages=[{"role": "user", "content": "Draft the opening scene."}],
    model="claude-opus-5-6",
    stream=True,
)
```

Setting `timeout` on the client is a poor match for this tool, because a client-level value also alters the limit for non-streaming requests such as the title ideas.